A sales engineer, Mei, wants to attend an industry event in another city, work from a shared office there for a few days, and speak on a panel sponsored by a vendor. Each part of the plan touches a different rule.

The policy-lookup skill in Anthropic's human-resources plugin lists four topics that apply. Remote Work covers WFH policy, remote locations, equipment stipend and coworking. Travel covers booking policy, per diem, expense reporting and approval process. Conduct covers the code of conduct, harassment policy and conflicts of interest. Growth covers professional development budget, conference policy and tuition reimbursement.

Mei can ask `/policy-lookup` about coworking for the shared office, about booking policy and per diem for the trip, about conflicts of interest for the sponsored panel, and about conference policy for the event itself.